To get more accurate readings of technical drawings from Claude Sonnet 5.5, a developer needs to pair two things. One is an effort setting, the control for how much the model thinks, of at least `high`; `xhigh` and `max` show the biggest gains. The other is a way for the model to inspect the image itself. That means giving it tools to crop, zoom, or run code on the drawing, which bring no gain on drawings at lower effort levels.